Parallel tool use on the Claude API is the case where the model calls several independent tools in one response. It saves time only if the application does its part. The code must run those calls concurrently instead of looping over them one by one, and it must return every result in a single user message, with the results placed before any text.